**December 17, 2026: four Claude Desktop settings end**

On December 17, 2026, Claude Desktop stops accepting four settings. To give notice of that date, the gateway began showing startup warnings for them as of Claude Code 2.1.340. An admin who starts the gateway on that release can therefore learn of the cutoff from the warnings. One of the settings concerned is `chatTabEnabled`.